Keisha, a cloud engineer at a hotel group, has just registered her company's own Microsoft Entra application so that fewer people can assume the Amazon Bedrock role behind Claude for M365 (Bedrock direct path). The registration exists, yet nothing uses it so far.

Three steps come next. In AWS, she adds her application ID to the identity provider's client ID list and to the role's trust policy, beside Anthropic's ID. In Entra, under Enterprise applications, she opens her application, adds everyone who should have the role under Users and groups, then sets "Assignment required?" to Yes under Properties. Then she reruns the wizard of the `claude-for-msft-365-install` plugin with `graph_client_id` set to her application ID:

```
/claude-for-msft-365-install:setup
```

She regenerates every manifest that uses Bedrock, Outlook's included, raises the number in each `<Version>` element, and redeploys. Removing Anthropic's ID remains the final step.